Enterprise-managed authorization, Claude's feature for provisioning Model Context Protocol (MCP) connectors through an identity provider (IdP), affects how long access tokens need to live. Anthropic says that checking access with the IdP is frictionless, so admins can shorten access token lifetimes without impacting productivity. When someone is deprovisioned, their connector access then expires fast instead of lingering on an old token.